**How Claude works with a personal OneDrive**

Files in a person's own OneDrive, along with shared items they have added to that OneDrive, are reachable by Claude after the person connects a personal Microsoft account on a Free, Pro, Max, or Ultra plan. The tools in Claude's Microsoft 365 connector that operate there are the `sharepoint_*` tools, even though their names refer to SharePoint. For personal accounts, `Sites.Read.All` is not used by these tools.